How does a script know when it has read everything? Amara, who mirrors lesson plans from Google Drive into her school's portal, asks this while writing her loop. She also wonders what to save so that tomorrow's run continues where today's ended.

Both answers are in the response of `GET /changes`, the Google Drive API v3 call that fetches modifications since a cursor given as `pageToken`. The endpoint reference in the google-drive plugin of the anthropics/claude-tag-plugins repository says the response holds one of two tokens. When it contains `nextPageToken`, more pages remain, so Amara requests again with that value as `pageToken`. When it contains `newStartPageToken`, her script has caught up. She stores the `newStartPageToken` value and uses it as the cursor for the next sync, which spares her from re-listing every file.